**Workspace customer-managed key versus the bucket's key**

The customer-managed key for a Claude Platform workspace is a permanent choice: after you attach it, the attachment stays. When the workspace also uses customer-owned storage under Enterprise Frontier Safeguards (EFS, beta), a second key is involved, the encryption key of the Google Cloud Storage bucket that holds the workspace's Sealed Safety Data. Pick a different key for the workspace than the one that the bucket uses.